Building the top-performing agent in the room was the goal set for participants in one competitive workshop at Code w/ Claude 2026 San Francisco, Anthropic's developer conference. Competitors were to work on a game harness shared by everyone, building agents and submitting runs against one another. A leaderboard on the big screen was to carry their scores along with a live feed of the game. This head-to-head build-off was titled "Agent Battle: Mine the most diamonds in 45 minutes."